Compliance API errors commonly arrive with status 400, 401, 403, 404, 409, 429, or a 5xx code. For example, an empty or unavailable `anthropic-version` value produces a 400 `invalid_request_error` on every endpoint. A 429 Too Many Requests response is tied to rate limiting: all `/v1/compliance/*` endpoints share 600 requests per minute for each parent organization (for each organization, in the case of a standalone Claude Console organization), and the remote session endpoints carry a second request budget on top.